Setting a source identity, the label that names the purpose of a session, has its own permission on the roles of a customer-held Enterprise Frontier Safeguards (EFS) S3 bucket. Only `anthropic-storage-broker-*` roles in AWS account `804820989669`, inside Anthropic's AWS organization, are allowed `sts:SetSourceIdentity`, and each role limits the permitted labels to its own list: the ingest role allows `anthropic-efs-ingest` and the media-erasure role allows `anthropic-efs-purge`, for example. In Anthropic's CloudFormation template, the ingest, read, maintenance, media-erasure and verify roles each hold this permission in a second trust statement, `AnthropicRolesNameTheirPurpose`.